Putting a workspace on a customer-managed encryption key (CMEK) through the Claude Admin API involves work in two places. Creating and validating the key happens on the external keys resource, with the `create` and `validate` methods of `client.beta.organization.external_keys` in the Python SDK (REST path `/v1/organizations/external_keys`). Neither method is the attach step. For that, the script turns to the workspace and updates it, naming the key through `external_key_id`.

```python
client.beta.organization.workspaces.update(
    "<workspace-id>",
    external_key_id="ekey_...",
)
```